Claude finds out how its wait turned out from plain text in Anthropic's Python loop for async tools on the Claude Messages API. If slow calls remain unfinished and none reported, the text gives the elapsed time: "No news. The wait ended after N seconds." With nothing in progress it says "No call is running.", and with new final results it says "A result arrived." Those final results sit after the response's own results in one `user` message.

```python
hold_start = time.monotonic()
late_results = take_finished(limit)  # wait for slow calls, up to limit seconds
held_seconds = int(time.monotonic() - hold_start)
```

The chosen text becomes the `content` of the `wait` call's `tool_result`, which carries no `status`.